An administrator at a publishing house is writing a short note for editors about what leaves their laptops when they use Claude Desktop. The company connects through Claude Platform on AWS, and she wants the note to be accurate about sessions where Claude runs commands in manuscript folders.

In Claude Desktop 19.39161.1 or later, a Claude-tab session in **Manual** mode asks the inference provider to review Claude's shell commands and sub-agents. Every request of such a session carries a description of the session, with details such as folder paths and a user name. The provider here is Claude Platform on AWS, which Anthropic operates even though billing runs through the AWS account. Users' conversations are sent to Anthropic. Her note should mention both points, and add that Claude Desktop offers no setting to turn the review off.